**A local MCP server that won't start because of its name**

When a user's own local MCP server and a server deployed by the organization have identical or similar names, Claude Desktop on 3P leaves the user's server unstarted. An exact match isn't required for the conflict. The user resolves it by opening the configuration file through **Edit config** and giving their server a different name, after which both servers can be used. Until then, the user's server carries the message "Replaced by organization's server".